`bump-plugin-shas`, an action in anthropics/claude-plugins-community, validates a plugin before moving its pin. For each stale entry, one whose pinned SHA differs from the upstream target, it clones the plugin at the new SHA and runs `claude plugin validate`. That check is the one that step 30 of the `validate-plugins` action would run. Passing entries are updated in `marketplace.json`. Failing entries are skipped and appear in the run summary. The `max-bumps` input caps how many stale entries a run handles and defaults to `20`.